The `thinking_tokens` count, nested at `usage.output_tokens_details.thinking_tokens` in a Claude API response, tells you how many output tokens were spent on thinking, the reasoning Claude does before it answers. The field matters because the output total covers all of that reasoning, while the response body holds only a summary of it or no thinking text at all. When the total looks too large for the words you received, this number accounts for the thinking share.